**Returning several tool results at once in MCP sampling**

After two tool calls with the IDs `call_123` and `call_456`, both results can travel back to the assistant together in Model Context Protocol (MCP) sampling. They go into one message with the role `user`, listed side by side:

```json
{"role": "user", "content": [
  {"type": "tool_result", "toolUseId": "call_123", "content": [{"type": "text", "text": "Result 1"}]},
  {"type": "tool_result", "toolUseId": "call_456", "content": [{"type": "text", "text": "Result 2"}]}
]}
```

This works through the array form of `content` on `SamplingMessage`, an interface that protocol version 2026-07-28 deprecated (SEP-2577) while keeping it specified for twelve months or more.